**Which exception does the Python Claude SDK give me for a 402 billing error? I can't find a class for it.**

The SDK has no dedicated class for 402. Catch `APIStatusError` from the `anthropic` package and compare its `status_code` attribute. Here `send_request()` is a placeholder for your own Claude API call:

```python
try:
    send_request()
except anthropic.APIStatusError as e:
    if e.status_code == 402:
        ...  # billing or payment problem
    else:
        raise
```

This pattern works for any status that lacks its own class, because `APIStatusError` catches every error response the API returns. It also catches an error event that arrives in a stream. Since it is that broad, place narrower classes such as `RateLimitError` before it.